**Q: What worries me about asking a model for references is getting a pointer to some document I never gave it. If I switch to the Claude API's citations feature, can that still happen?**

The citations feature will not return a citation that points to a document, or to a location, that wasn't provided as a valid source. If you send five help articles as documents with citations enabled, the citations in the response refer to places within that supplied material. This is one of the feature's advantages over prompt-based citation techniques, meaning approaches where you instruct Claude in the prompt to produce its own references. The constraint covers both levels you might care about: which document is cited, and which location in it.